Before quoting a multiple, investors who compare leverage calculations from different sources should check which definition each figure uses. Credit-agreement Consolidated EBITDA and company-reported adjusted EBITDA are two such measures, and unlevered free cash flow cannot be compared with either of them. Both cautions come from the "Example Capital Research" flash note on Permira's offer for Squarespace, a synthetic document rather than real research, included as example data for the knowledge wiki quickstart in the anthropics/claude-quickstarts repository.